Divers on a coral reef survey upload high-resolution transect photos, and the analysis script has handled dives of 12 or 18 pictures without trouble. After a long dive with 34 pictures from the same camera, the Claude API answers with an `invalid_request_error` that mentions "many-image requests".

The number of images caused the change. A request of 20 or fewer images allows each one up to 8000x8000 px. Above 20, a stricter per-image dimension limit applies to every image in the request, including the first 20. An image over that limit is rejected, and the error message states the current limit in pixels.

The developer has two fixes that work on all platforms. One is to resize each photo so that neither dimension exceeds 3,000 px. The other is to split the dive into requests of 20 or fewer image and document blocks.